**My safety hook crashed and the tool call wasn't blocked. Isn't a crash supposed to stop it?**

No, not by default. In the Claude Agent SDK, a hook is a callback that runs on an agent event. On most events, when the callback throws or returns output that fails validation, the action goes ahead. For a `PreToolUse` guard, which runs before a tool call, a crash means the call continues into the normal permission flow.

Your app is told about it: it receives an `SDKInformationalMessage` warning whose `tag` is `hook_callback_failed`. In Python, read `tag` from `SystemMessage.data`.

If you want the failure to stop the call, set `onFailure: "block"` (TypeScript Agent SDK v0.3.317 or later) or `on_failure="block"` (Python Agent SDK v0.2.177 or later) on the hook's matcher.